During the first week of a rollout at a transit authority, a planner tries Claude for Government and gets stopped by this line: "Single sign-on isn't configured for your organization yet." The project manager assumes the email domain was never set up.

The domain is fine. This message means the domain is verified, but no identity provider, the agency service that members sign in through, is connected to the tenant. The fix is to connect single sign-on on the Identity and access page. A tenant administrator registers Claude for Government as an application in a provider that supports SAML 2.0 or OpenID Connect, such as Microsoft Entra, Okta, or ADFS, and enters the provider's connection details. Connecting requires a tenant administrator whose email address is at a verified domain. Primary Owners and tenant administrators who see the message can use the emailed link.